# Three ways a good credential still gets a 401 from the Claude API

A 401 `authentication_error` does not always mean the credential is bad. In each case below the developer holds a valid secret that is sent in the wrong header, overridden by another value or ignored along the way.

**Case 1: right token, wrong header.** A raw HTTP script sends an OAuth token like this:

```http
x-api-key: <token>
```

OAuth tokens are not accepted there. The header has to be:

```http
Authorization: Bearer <token>
```

**Case 2: right token, overridden.** A container defines both `ANTHROPIC_AUTH_TOKEN` and an old `ANTHROPIC_API_KEY`. When both variables are set, the API key takes precedence, and some older SDK major versions send both headers. The stale key fails the request however valid the token is. Unset the variable that is not meant to be used, which here is the key.

**Case 3: right key, ignored by a gateway.** Traffic passes through a proxy that looks only at `X-Api-Key`. The client is an SDK or `ant` release whose default API version is `2026-10-21`, and such releases send the API key as `Authorization: Bearer`. Microsoft Foundry clients are the exception and do not send it that way. Update the gateway so that it reads `Authorization`.

| Clue | Likely case |
| --- | --- |
| Hand-built HTTP request with an OAuth token | 1 |
| Two credential variables in the environment | 2 |
| A gateway in the path and a client defaulting to `2026-10-21` | 3 |

When none of these clues fits, return to a standard setup. Either set `ANTHROPIC_API_KEY` to a current key, or run `ant auth login` and build the SDK client with an empty constructor.